**Picking `allow once` on a blocked command in Claude Code**

To approve a blocked command a single time, press Ctrl+X O while Claude Code shows the `Blocked by auto mode` prompt. The shortcut selects the prompt's `allow once` option and needs Claude Code v2.1.345 or later. A different key sequence can be set in the keybindings file as long as it starts with a Ctrl or Alt key combination and sits in the `PermissionPrompt` context. The action name to use there is `permissionPrompt:allowBlockedOnce`.